# Design note: what a passing check means in the MCP Inspector CLI

Three kinds of check in the MCP Inspector CLI draw the line between exit `0` and failure in different places, and a CI author needs to know each line.

**Skill verification treats an unproven result as a failure.** `--verify` checks a server's skills against SEP-2640. A violation, meaning a conformance, digest or size mismatch, exits `7`. When the CLI couldn't check every skill within its read bounds, it exits `8`. Under `--verify --require-digests`, a skill that advertises no digests exits `9`. An empty catalog fails too: `skills/list --verify` exits `13` with the code `skills_empty`, since reporting "verified" over zero skills would be a false pass.

**Server Card checks fail on failed checks and tolerate warnings.** A Server Card is a JSON document describing a remote server's URL, headers and protocol versions. `--method server-card/check` tests how one is hosted, prints its report first, and exits `15` (`server_card_check_failed`) if any hosting check fails. An unreachable card, a schema error or missing CORS headers all count. Warnings leave the run passing. A `400`, `404`, `405`, `406` or `410` response means no card is offered, so the remaining checks are skipped and that run exits `0`.

**Load tests pass unless given a limit.** A completed `--load` run, which calls a target repeatedly and concurrently, exits `0` whatever its error rate. Setting a threshold or a baseline changes that: a breach exits `10` after the summary is printed, and the `code` in the JSON error line on stderr names the check, such as `load_regression` or `load_p99_exceeded`.